**Q: Our Entra app already lists `https://pivot.claude.ai/msal-redirect.html` as a redirect URI. I figured Microsoft sign-in for the Claude add-in needs it, so I left it. Right call?**

Probably not, because this sign-in doesn't need that URI. Microsoft sign-in, which lets Claude for Microsoft 365 connect to Foundry or a gateway with the work account signed in to Office, uses `brk-multihub://pivot.claude.ai` on a Single-page application platform in the Entra app registration.

Remove `https://pivot.claude.ai/msal-redirect.html` from the app unless one exception applies: a manifest's sign-in or Bedrock's sign-in uses this same app in Office on the web. Check for that use first, and keep the URI only if you find it.